**I set `max_characters` to 10000 on Claude's text editor tool. The API trims long files for me now, so I can return the whole thing, right?**

No, the trimming belongs in your code. The text editor tool (`str_replace_based_edit_tool`) runs on your side, and your application is what executes the `view` command when Claude asks to see a file. If the tool configuration includes `max_characters`, your handler reads the file, shortens the contents to that length, and only then sends them to Claude in a `tool_result` content block. With a value of 10000, that means cutting the text to 10,000 characters before returning it. The parameter is optional and works only with `text_editor_20250728` and later versions of the tool.